An IT manager notices that nearly every app her company pays for now ships with its own assistant, and she wonders whether a separate central AI is still worth setting up. Steve Klementowski, VP of AI at the data security company Cyera, addressed this in a Q&A about Cyera's use of Claude. He said AI built into an individual tool is sometimes good for working in that tool. At the time of the interview, though, Cyera had connected 40 tools to Claude and had built four or five homegrown MCP servers. Klementowski argued that this setup is tough to replicate with assistants built into single products, and gave his reason: "You can only create so many central focal points."